**Revoke the setup tokens that you got** is the unconditional first step of the cleanup after a Claude Enterprise MCP tunnel domain or ID fix. An Owner goes through **Setup tokens** for the correct tunnel and revokes each one that you obtained, passing over any that is already revoked. Helm installs add one action: delete any `tunnel-setup` Secret. On a research preview tunnel in claude.ai, the correction procedure applies only on release 3.0.0 or later.